An incident playbook at a ticketing company has a step labelled "pull the plugin while we look at it". The developer automating that step has to decide what it should do for a suspicious Claude plugin, and whether the action can be undone if the review comes back clean.

The Plugins API, available to Claude Enterprise organizations only, offers two options for taking a plugin away from members during a review. One is reversible and applies to organization-owned plugins. The other is permanent.

The playbook should therefore check ownership first. A plugin's `owner` field reads `{"type": "organization"}` for an organization-owned plugin, or `{"type": "user", "user_id": "user_..."}` for one in a member's personal marketplace. For an organization-owned plugin that may return after review, the reversible option fits. The review itself uses the version's files, downloaded with `GET /v1/organizations/plugins/{plugin_id}/versions/{version}/content`.